What should you gather before any retraining of Claude on legal summaries begins? Gather the outputs that went wrong. A lease summary might omit a critical term, misread what a clause means in context, or use an unsuitable legal term. Building a collection of such inadequate summaries comes first when fine-tuning Claude (training it on your own dataset, which for now is possible only via Amazon Bedrock), and the step is called identifying errors.